**Q: Our clinic handles state and federal matters. Do I have to choose between Illinois bands and federal bands in the Claude legal-clinic plugin?**

There is no choice to make. In the Claude for Law School Clinics plugin, plausibility bands are typical deadline ranges used by the `/legal-clinic:deadlines` checks, and the federal table is always loaded alongside any state's table. The two tables in `legal-clinic/references/plausibility-bands/IL.md` differ in how complete they are. The federal rows already contain typical ranges, such as 90 days after the complaint is filed for Rule 4 service of process. The Illinois rows are still `[FILL IN]` placeholders waiting for the supervisor. Citations in both tables remain `[model knowledge — verify]` unless they have been replaced with a connector-retrieved or supervisor-provided source.